"It only reads logs," says a developer at an event-ticketing company, about to write a Claude Console credential into the config file of the forwarder that ships events to the team's monitoring system.

The credential does more than that. A Console Admin API key (`sk-ant-admin01-...`) that reads the Activity Feed of Claude's Compliance API is the same key that manages the Claude Console organization through the Admin API. Whoever finds it in the file holds a key for both.

Treat it like a production database credential. It belongs in a secrets manager, never in source control and never in SIEM forwarder configuration (a SIEM is a system that collects and analyzes security logs). The team stores the key in its secrets manager and keeps the value out of the file. Compliance Access Keys (`sk-ant-api01-...`) call for the same handling.